`online-mode=false` is a setting in `server/server.properties` of the Agent Battle bot server, part of the anthropics/cwc-workshops repository. The bot server's README calls it load-bearing. It removes the Mojang authentication requirement from the Minecraft server, which lets audience members join with any username and without a Microsoft account.

```
online-mode=false
```